# Archive or delete? Retiring a Claude Managed Agents session

Sessions in Claude Managed Agents (beta) are stateful resources: the platform stores each transcript until you delete it. Managed Agents is not eligible for zero data retention (ZDR), with one exception, self-hosted Managed Agents under Legacy ZDR. A cleanup job therefore needs to know which of its two possible actions it took, and the event stream tells them apart.

**Archiving** produces `session.status_terminated`. That event is ambiguous as a receipt, because an unrecoverable error ends a session with the same type. A job that sees it on a session it never archived should consider a failure.

**Deleting** produces `session.deleted`. Any active event stream ends at that point and the session emits nothing further, so a listener should stop waiting.

The other three session statuses are not endings:

| Session event | Thread counterpart | Meaning |
| --- | --- | --- |
| `session.status_running` | `session.thread_status_running` | Work is in progress |
| `session.status_idle` | `session.thread_status_idle` | Waiting for input; includes `stop_reason` |
| `session.status_rescheduled` | `session.thread_status_rescheduled` | Retrying automatically after a transient error |

Termination has a thread counterpart too. Once `session.thread_status_terminated` arrives, that thread accepts no more input. Archiving can cause it, and so can an unrecoverable error. An advisor thread also terminates when its consultation ends, which is not a fault. The cleanup job has no archiving to do for threads that belong to a workflow run, since the server archives those on its own.

Match on the full type string. A check that looks only for the suffix `status_terminated` would treat one finished advisor thread as the end of the whole session.